**On a Mac, I assume the nextflow-development skill has me install Docker with apt-get, same as on Linux?**

No. The `apt-get` commands in that skill's installation guide, part of Anthropic's bio-research plugin, belong to its Linux instructions. For macOS the guide says to download Docker Desktop from https://docker.com/products/docker-desktop.

To confirm that Docker works, the guide gives one verification command, placed after both the Linux and macOS instructions:

```bash
docker run hello-world
```

So a Mac user's Docker setup for Nextflow has two steps in this guide: get Docker Desktop from that address, then run the `hello-world` check.